**Four misconceptions about hill-climbing patches**

Hill-climbing a Claude-powered app means running a fixed eval, changing the app, and running the eval again. Cases are divided into a train split, whose transcripts may be read, and a held-out test split. Four beliefs about each round's patch tend to mislead.

*"A careful round edits one line."* Rewording a line is the weaker option. The aim is to fix the targeted behavior at its root, by rewriting the prompt section that causes it or by adding the rule or capability that is missing.

*"A root fix must be a long diff."* Length is not the measure; effect is. One missing fact, one new tool or a different `effort` setting can be the complete fix.

*"A patch that edits four places is four changes."* It is one change if it rests on one hypothesis about why cases fail and every hunk of the unified diff serves that same behavior. Such a patch is kept whole or reverted whole. The opposite case, several unrelated fixes packed into one round, is avoided. Only a breadth pass bundles fixes, and it does so for gaps that are each too small to measure alone.

*"Quoting the failing cases in the prompt makes the fix precise."* Pasting nouns or phrases from train cases into the prompt is the fastest route to overfitting: train scores rise and held-out cases gain nothing. If a travel assistant fails on three Lisbon itineraries because it ignores stated budgets, the patch should address ignoring budgets and leave Lisbon out. The behavior generalizes, while the content of the failing cases does not.